A link printed by a sports league's scheduling assistant opens on "Session not found," although the run clearly started. The developer had wanted to click through and watch the work instead of parsing the event stream.

Claude Managed Agents sessions have a live view in the Console at `https://platform.claude.com/workspaces/{workspace}/agents/sessions/{session.id}`. The catch is `{workspace}`: `default` is right only when the API key belongs to the organization's Default workspace. Otherwise it must be the workspace's ID, which the session response does not include. Read it from the Console URL bar or keep it as a config value.

```ts
// TypeScript; workspaceId comes from the app's config
console.log(
  `https://platform.claude.com/workspaces/${workspaceId}/agents/sessions/${session.id}`,
);
```

From the error page, the **Search workspaces** button locates the session, but there is no automatic redirect.